Starting a holding letter or a negotiation track in the matter is the next move when the chosen answer to an incoming cease-and-desist letter is to negotiate. Claude is told to take that route once the triage memo recommends negotiating and the user confirms. The direction is part of Step 7 ("Hand off") in the receive mode of `/ip-legal:cease-desist`, the cease-and-desist skill of the ip-legal plugin in Anthropic's claude-for-legal repository.